**No cache hits at all: compare consecutive requests**

Prompt caching is set up for a tool-using Claude API conversation, yet each request misses. Compare two consecutive requests and look for a setting that differs. An effort level or thinking configuration that shifts must be held fixed for as long as the cached conversation lasts. A shifting tool selection setting can either be made stable or have the `cache_control` breakpoint placed ahead of where it varies. The three likely suspects are `tool_choice`, the thinking configuration and `output_config.effort`.